# Questions after adding a dependency to a Claude Code bundle plugin

A bundle is a Claude Code plugin, such as `backend-standard`, that installs a curated set of other plugins as its dependencies.

**Where does the new plugin go?**
Add it to the `dependencies` array in the bundle's `.claude-plugin/plugin.json`, then publish a new version of the bundle. The array accepts a mix of unversioned and constrained entries:

```json
"dependencies": [
  "audit-logger",
  { "name": "secrets-vault", "version": "~2.1.0" }
]
```

**Will existing users get it automatically?**
That depends on auto-update. If the marketplace doesn't auto-update by default, users can turn auto-update on for it. The next auto-update then brings the bundle to its new version and installs the added dependency, an install that needs Claude Code v2.1.319 or later.

**Can a user update manually instead?**
Yes, in two steps. The first runs in a shell:

```bash
claude plugin update backend-standard
```

The second is `/reload-plugins` in an open session, which installs the dependencies that were just added.

**What if the new dependency comes from another marketplace?**
Its marketplace has to be listed in the `allowCrossMarketplaceDependenciesOn` allowlist, unless the user already has the dependency enabled at the same scope. Otherwise, the result of an install depends on where you declared it. With a `plugin.json` declaration, the install finishes without the dependency and the plugin then fails to load. With a declaration in the marketplace entry, `claude plugin install` refuses, reports that the dependency is in a marketplace "which is not in the allowlist", and names the field to set.